Help desk tickets about Claude for Word keep arriving as screenshots of the chat pane, and the technician handling them can't tell what the server actually said. The organization connects the Claude for M365 add-ins through a third-party platform: an LLM gateway, Amazon Bedrock, Google Cloud Vertex AI or Microsoft Foundry.

The add-in can hand over the underlying message. Next to the error, the user selects Copy error details or the copy icon. In the copied text, the part under `Raw error` is the gateway's or cloud provider's own message. This works for a 400 error ("Something went wrong with your request") and for a 401 authentication error. The technician updates the ticket form to ask for the pasted details, and for a rejected request also checks the gateway or provider logs, which have more.